**Delete Environment and Archive Environment**

`DELETE /v1/environments/{environment_id}` deletes an environment by ID and returns a confirmation of the deletion, as listed in the Claude API beta reference. `POST /v1/environments/{environment_id}/archive` archives an environment by ID. An archived environment cannot be used to create new sessions.

```
DELETE /v1/environments/{environment_id}
POST   /v1/environments/{environment_id}/archive
```